To compare writing styles, a sales-email drafting tool stores one model name per draft, copied from the stream's opening event. Drafts that were finished by a backup model end up filed under the wrong name.

With server-side fallback on the Claude API (beta header `server-side-fallback-2026-07-01`), a refusal partway through a stream leaves `message_start` naming the requested model. The model that took over appears later, in the `to.model` of the last `fallback` block and in the `fallback_message` entry of the final `message_delta`. In Python, with the streamed blocks collected into a `content` list:

```python
handovers = [b for b in content if b["type"] == "fallback"]
if handovers:
    model = handovers[-1]["to"]["model"]
```

The same caution covers `usage.service_tier`, `usage.inference_geo` and `usage.speed`. Their values come from `message_start`, so they describe the attempt that opened the stream.